An equity research analyst reviewing a peer comparison asks two questions of every figure: where did it come from, and does it cover the same period as the figure beside it? Revenue from one fiscal year set next to a rival's revenue from another would make the comparison misleading.

The competitive-analysis skill in the Market Researcher plugin, part of Anthropic's financial-services repository, puts both questions into the content checks of its quality checklist. Before finishing the deck, Claude is told to confirm that every number has a citation. It is also told to confirm that all metrics come from the same fiscal period, or are flagged if they do not. The skill's example of a properly sourced figure reads "Embedded payments is $80-100B in 2024, growing 20-25% CAGR (McKinsey 2024)".